After a merger, Devon's company has two Claude organizations paired to different workspaces inside one Slack Enterprise Grid. A sales engineer from the other side of the business mentions Claude in a shared channel and sees "Claude can't work with you in this conversation", a notice only he can read. Devon, an admin, needs the engineer working with Claude under Devon's organization.

In Claude Tag, the fix has two parts when another Claude organization is paired in the Grid. Devon adds the engineer to a workspace paired to Devon's Claude organization, and the conversation moves to a channel that belongs to that workspace alone. The shared channel isn't the place to continue.

Devon can confirm the result by having the engineer mention Claude in the single-workspace channel. If the fix worked, the notice doesn't appear.